Legacy zero data retention (Legacy ZDR) on the Claude API excludes third-party integrations. Data that a third-party website, tool, or other integration processes is not covered by Anthropic's arrangement. Some of those services may have similar offerings of their own, so review the data handling practices of each service individually. Flagged content and legal holds are excluded from Legacy ZDR too, and Anthropic treats them under the retention that applies regardless of arrangement.